The developer of a classroom quiz generator has several workspaces in one AWS account. He wants just two of them to make any call on a certain key, including the call that describes it.

For customer-managed encryption keys (CMEK) on Claude Platform on AWS, listing compartment IDs in the key policy's `StringEquals` entry limits encryption and decryption. To cover every call, `kms:DescribeKey` included, he replaces the `aws:SourceArn` value with a JSON array of full workspace ARNs in both service principal statements:

```json
"ArnLike": {
  "aws:SourceArn": [
    "arn:aws:aws-external-anthropic:<REGION>:<AWS_ACCOUNT_ID>:workspace/<WORKSPACE_ID>",
    "arn:aws:aws-external-anthropic:<REGION>:<AWS_ACCOUNT_ID>:workspace/<WORKSPACE_ID>"
  ]
}
```

Each entry gets one workspace's ID, which starts with `wrkspc_`. After this change the `StringEquals` entry is optional, so he can keep it or remove it.